**`plugins.list` and `plugins.delete` in the Anthropic TypeScript SDK**

`client.beta.organization.plugins.list({ ...params })` lists an organization's plugins through GET /v1/organizations/plugins and returns a `BetaPluginsPageCursor`. `client.beta.organization.plugins.delete(pluginID, { ...params })` deletes one plugin through DELETE /v1/organizations/plugins/{plugin_id} and returns a `BetaDeletedPlugin`. Both methods are in the beta namespace. `list` takes only a params object, while `delete` needs the plugin's ID ahead of it.

```ts
await client.beta.organization.plugins.list({ ...params });             // BetaPluginsPageCursor
await client.beta.organization.plugins.delete(pluginID, { ...params }); // BetaDeletedPlugin
```